The feature-risk-assessment skill in Anthropic's `product-legal` plugin hands off to AI governance when an AI feature triggered the deep dive, which the skill says is often the case. It runs this command in parallel or immediately after:

```
/ai-governance-legal:aia-generation [feature]
```

The two resulting documents are not duplicates. The feature risk assessment (FRA) is a product-legal decision doc that frames the decision, whereas the AIA documents the AI system specifically, in the format AI governance needs, and serves as the governance record.